"Plugin security and trust" is the Claude Code guidance that explains what a plugin can do on your machine and how to review one before you install it. It is the recommended reading before you add a third-party marketplace, which is a plugin catalog published by its author. The reason is that Anthropic doesn't review third-party marketplaces.